Developers checking which MCP version and extensions Claude supports can find a one-line answer from Anthropic: "Claude supports MCP 2.0, with the MCP Apps and Enterprise Managed Auth extensions." That sentence closes the changelog entry titled "Submit plugins to the Claude directory with a new submission portal," which introduces plugin submission for developers on paid Claude plans.